An application driving a Claude Managed Agents session has six things it can do by sending events. Talking to the agent uses `user.message`, and cutting in while it runs uses `user.interrupt`. Ruling on a paused tool call takes `user.tool_confirmation`, while handing back a custom tool's output takes `user.custom_tool_result`. Kicking off iteration graded against a rubric is the job of `user.define_outcome`. Adding lasting system-level context falls to `system.message`, which is rejected when the agent's primary model lacks support for it. One endpoint receives all six: `POST /v1/sessions/{id}/events`.